Suppose one team in an organization should have a feature and nobody else there should. In Claude for Government, when the setting is a simple value (each level replaces the value above it), the pattern is off for the organization, on for the group. Both edits happen on the organization's Config page, under **Settings > Config** in the admin portal: save the off, pick the team's SCIM-pushed directory group in the scope bar, and switch it on. **Code in Claude Desktop** is a setting handled this way.